# How Claude renders the Word documents in k12-lesson-differentiation

`k12-lesson-differentiation` is one of four skills in Anthropic's `anthropics/k12-teacher-skills` GitHub repository. It adapts an existing lesson into tiered versions. On its Word path, where the documents are delivered as editable Word files, the skill gives Claude this procedure. It starts once `differentiation.json`, the file that the documents are rendered from, has already been written.

1. **Check the JSON against the renderer's conventions.** Claude reads the "Word path only" part of `references/differentiation-json.md`, which explains how the renderer reads headings, tables, writing space and print-safety. It adjusts `differentiation.json` if needed. The document templates in the subject file apply as written.

2. **Render in the same turn.** A single command produces all four Word documents:

   ```bash
   bash scripts/render_all.sh differentiation.json "$OUTPUT_DIR"
   ```

   That one invocation writes `teacher_plan.docx`, `worksheet_group_a.docx`, `worksheet_group_b.docx` and `worksheet_group_c.docx` into `$OUTPUT_DIR`, along with `.html` and `differentiation.json` working files.

3. **Verify the output.** Claude lists `$OUTPUT_DIR` and confirms that each document exists both as a `.docx` and as an `.html` file. When either one is missing or tiny, Claude runs the script again.

4. **Hand over the set.** The teacher receives all four Word documents together. Claude attaches the teacher plan last, because chat surfaces stack attachments newest-first and the last one attached lands on top.